Someone writing a language-tutoring app in Ruby already traces her Claude API calls. A teammate has asked her to switch the tracing setting for content to `:content`, and she is unsure where it goes. Her first draft put it at the top level of the client's arguments.

The setting is the OpenTelemetry content mode of the Anthropic Ruby SDK, and its key is `content_mode`. It sits two hashes deep: inside `traces`, which sits inside the `open_telemetry` option of `Anthropic::Client.new`. The value is written as a Ruby symbol.

```ruby
client = Anthropic::Client.new(
  open_telemetry: {traces: {content_mode: :content}}
)
```

Reading the path from the outside in gives `open_telemetry`, then `traces`, then `content_mode`. If she also passes a `tracer_provider:` key, it goes beside `traces:` in the `open_telemetry` hash, while `content_mode` stays inside `traces`.